The presumed non-binders in the Binder Gauntlet back-test against PD-L1 all scored low on "all three", the mean ipSAE interface confidence of two ESMFold2 configurations and Protenix. Top7 was highest at 0.24, followed by the anti-EGFR adnectin at 0.22, the anti-HER2 DARPin H10-2-G at 0.16 and the single-chain Fv brolucizumab at 0.15; the rest scored 0.06 or below. Taken alone, Protenix gave the highest values for negatives: 0.44 for Top7, 0.42 for brolucizumab and 0.33 for the adnectin.